Claude Docs is a Claude feature for writing living documents together with Claude and the people you work with. When you ask for a doc in a conversation, Claude first asks clarifying questions, then drafts the doc on screen in front of you and leaves comments that explain its choices. From there you can edit the text yourself, ask Claude for the next pass, and share the doc by link. None of these steps requires moving the work into another tool.